`tool_choice: {"type": "auto"}` is the replacement for forced tool use on Claude models that reject `any` and `tool`, such as Claude Opus 5.6 and Claude Sonnet 5.5. It lets Claude decide whether to call a tool, so the prompt should state the expectation, for example "Use the get_weather tool to answer".

```json
{
  "tool_choice": {"type": "auto"}
}
```

Because `auto` does not guarantee a call, the application should check that one was made and retry if it wasn't.